An analyst at a payments company spends his days checking new business customers, clearing screening alerts that turn out to be harmless, and confirming that submitted paperwork is genuine. His manager asks whether AI could take on part of that.

Parcha builds AI agents for this work. It is listed under Business intelligence in Anthropic's "Powered by Claude" directory, a curated list of businesses that use Claude. Parcha's agents help fintechs and banks carry out financial crime compliance. According to its listing, companies like Airwallex, Pipe, Flutterwave and IG use them for three tasks: business due diligence, reducing false positives in AML (anti-money laundering) screening, and verifying documentary evidence in real time. Those three tasks correspond to the analyst's customer checks, harmless alerts and paperwork review.